**I've been asked to run an Agent Battle session for my colleagues. I assumed `host.sh` is the normal way to get the event going. Is that so?**

Not quite. Agent Battle, the Minecraft workshop in Anthropic's `anthropics/cwc-workshops` repository, does assign `host.sh` to the facilitator, but it labels the script as the fallback path: it provides a self-hosted event server. Start instead with `HOST.md`, the facilitator runbook, which is where the workshop README sends anyone hosting a session. The event server is the shared service that participants' bots connect to, and it includes the leaderboard. Participants use neither file, since their launcher is `setup.sh`.